A `tools/call` response in Model Context Protocol (MCP) version 2026-07-28 can return a tool's output as unstructured text. In this example the server answers a weather request with one text block in `content`, sets `resultType` to `"complete"` and sets `isError` to `false`. The `id`, `"call-tool-example"`, is the same `id` the client put on its request.

```json
{
  "jsonrpc": "2.0",
  "id": "call-tool-example",
  "result": {
    "resultType": "complete",
    "content": [
      {
        "type": "text",
        "text": "Current weather in New York:\nTemperature: 72°F\nConditions: Partly cloudy"
      }
    ],
    "isError": false
  }
}
```